**Paging through Claude Managed Agents sessions works fine until a user changes the sort or the date range, and then I get a 400. Are all parameters locked once I have a cursor?**

Only two changes cause that error on `GET /v1/sessions` in Claude Managed Agents (beta). The `page` cursor is an opaque value that encodes the `order` (`asc` or `desc`) of the request it came from, so sending it with a different `order` returns a 400. You also get a 400 if you change a `created_at` filter so that the cursor's position falls outside it. In those two cases, drop the cursor and request the first page again. Every other query parameter can vary from one paginated request to the next, including `limit` and the remaining filters.